The maintainer of a data-pipeline copilot on Opus 5.5 wants to understand why edited history loses reasoning, then repair her code, and she is unsure which Claude API skill subcommand to run first.

The topic is preserved thinking, the check that ties `thinking` blocks to the conversation that produced them. The `migrate` subcommand explains the check and lists the append-only form of each edit, which suits her first goal. `preserved-thinking-migration` is the executable form for a harness that already exists: scan, measure, fix, re-measure. That covers the repair.

She does not need to run `cost-optimize` first, since it is a sibling and not a prerequisite. If she has already run it, its audit for mid-task cache-breakers is relevant. A prefix edit found there, meaning a change to content already sent, is the same finding as a preserved-thinking break.